Fatima administers the infrastructure in front of a Model Context Protocol (MCP) server on Streamable HTTP. Users report that when a tool pauses to ask them something, the connection is gone before they finish typing. The application's own timeout is generous, but a load balancer sits in between.

SEP-2260, a Final MCP proposal created 2026-02-16, warns about this case: short timeouts enforced by infrastructure such as load balancers may terminate the connection before the user responds to a nested server request, one sent inside a client request. For Streamable HTTP, transport-level SSE keepalive mechanisms SHOULD be used to keep connections alive and reset timers. MCP `ping` requests, the protocol's liveness check, MAY be used in addition for protocol-level responsiveness checks. Fatima's team therefore starts with SSE keepalives and treats `ping` as optional. Any later changes are in the current MCP specification.